**Converting a plain `messages.create` call to use refusal fallbacks**

*My TypeScript code calls `client.messages.create` with Claude Fable 5.2. Can I just drop `fallbacks` into that object and be done?*

Adding the parameter is one of three edits. Server-side `fallbacks`, which re-runs a policy-declined request on another model within the same Claude API call, is in beta. So you move to the beta namespace, declare the beta in `betas`, and then list the fallback model:

```typescript
const response = await client.beta.messages.create({
  model: "claude-fable-5-2",
  max_tokens: 16000,
  betas: ["server-side-fallback-2026-07-01"],
  fallbacks: [{ model: "claude-opus-4-8" }],
  messages: [{ role: "user", content: "Review this network config." }],
});
```

Here Claude Opus 4.8 takes over if Claude Fable 5.2 declines. The Batches API rejects the parameter, and it is unavailable on Amazon Bedrock, Vertex AI and Microsoft Foundry.